`policy_categories` values, `enforcement_action` types, close reasons in `status.reason.type`, and Safety Notice kinds in `kind.type` are all open-ended in Anthropic's Safety Cases API (beta, part of the Compliance API). Anthropic can add new ones, and it can add new fields as well. A client should accept whatever it doesn't recognize. For example, a Safety Case whose `policy_categories` holds something other than a known value like `cyber` should still be accepted instead of rejected.